**Writing runbook entries for Compliance API errors**

An on-call runbook for a Claude Compliance API integration can quote error messages word for word. The messages are stable enough for that purpose, and an engineer who pastes one into a search box finds the entry quickly. They might be reworded over time, however, so each entry should be filed under its HTTP status code and `error.type`, the two values that belong to the API contract. Error-handling code and alert rules should match on those same two values and not on the `message` string.

The two entries below share both values, since each is a 400 with type `invalid_request_error`.

*Entry 1. 400, `invalid_request_error`, recognized by its message.*

```text
Compliance API is not enabled for this organization
```

The key is valid. The Compliance API is off for the organization the key belongs to, or for the parent organization it belongs to, either because nobody has enabled it yet or because an administrator turned it off. Enable the Compliance API, then resend the request.

*Entry 2. 400, `invalid_request_error`, recognized by the code `api_key_not_restricted_to_organization`.*

```text
The Compliance API is on for this organization and off for its parent organization, and this key is not restricted to this organization. Create a new key restricted to this organization.
```

Create a new Console Admin API key in that organization, then resend the request.

When status and type coincide like this, the tiebreaker has a fixed order. Read `error.details.error_code` first, because a response that carries a code is identified by it, as in Entry 2. The message is the fallback when no code is present, as in Entry 1. Only a few responses need the tiebreaker at all.